Tests for a chess-coaching service only assert that Claude API calls succeed. All of them pass, yet the coach sometimes forgets the opening under discussion, and some requests never get smaller after summarizing.

The service uses on-demand compaction (beta, header `compact-2026-09-04`), which returns a signed `compaction` block that the application swaps in for the summarized messages. Two swap mistakes can pass without an error:

* **Block missing from a later request:** Claude gets no summary. On models with preserved thinking, this also invalidates thinking since the swap, plus earlier thinking unless the full history is resent.
* **Summarized messages left after the block:** the API sends them to Claude again. On models with preserved thinking, thinking in those messages and after them becomes invalid.

Useful tests inspect `messages` directly: one block in first position, and none of the summarized messages remaining.